Before rolling a messaging add-on out to his design studio, Tomás wants an inventory of what actually comes in the package and which server it talks to.

The Claude marketplace listing for Ando, a team messaging plugin for people and AI agents, answers both questions. The plugin includes one connector, named Ando, which connects to `mcp.ando.so`. Six skills come with it:

- `ando-alert-channel`, for alerts and event feeds in a channel
- `ando-build-mini-app`, for building miniapps
- `ando-catch-up`, for activity summaries
- `ando-connect-apps`, for connecting the team's apps
- `ando-connect-first-agent`, for connecting a first agent
- `ando-coordinate-work`, for turning discussions into next steps, owners, and tasks

Tomás can record the address `mcp.ando.so` and those six names as the plugin's listed contents.